"Stop generating" is the newest button in a speechwriting tool, and since it shipped, the Java service logs an exception each time someone presses it. The handler quits reading Claude's streamed reply and then asks for the finished message anyway.

The exception comes from `MessageAccumulator`, the Anthropic Java SDK helper that rebuilds a message from stream events. Its `message()` method returns a `com.anthropic.models.messages.Message`, but it throws unless the stream was read to its end. The call therefore belongs only on the path where the stream is fully consumed:

```java
MessageAccumulator accumulator = MessageAccumulator.create();
try (StreamResponse<RawMessageStreamEvent> streamResponse = client.messages().createStreaming(params)) {
    streamResponse.stream().forEach(accumulator::accumulate);
}
Message message = accumulator.message();
```

On the path where the user cancelled, the handler skips `accumulator.message()`.